**How a user starts an incognito chat**

To begin a conversation that won't appear in history or search and that leaves Claude's memory unused, a user of Claude Desktop on third-party platforms (3P) goes to the home screen and looks at the top right corner. This works once the organization runs version 20.10192.0 or later and has changed `incognitoChatsEnabled` from its default of off to `true`. The control there is a ghost icon, and its name is **Use incognito**.